**Q: I'm new to the S&P Global funding-digest skill in anthropics/financial-services. If I ask about fintech, it only covers the companies on its built-in seed list, right?**

No. The skill's Sector Seed Companies Reference (`sector-seeds.md`) calls its seed lists, the starter companies for each sector, starting points only. It tells Claude always to expand them with `get_competitors_from_identifiers` and to validate them with `get_info_from_identifiers`. Fintech seeds such as Stripe and Plaid therefore begin the company universe rather than define it. The reference states that all of its seeds have been validated against S&P Global's identifier system. If a seed still fails to resolve, Claude is told to try the alias listed in parentheses beside it before dropping the company.